# How an EDR sensor gets into the Claude Cowork virtual machine

Claude Cowork, when it works on a user's computer, runs shell commands and code in an isolated virtual machine (VM). This is true whether Cowork is used on its own or through the unified Claude experience that combines chat and Cowork. An endpoint detection and response (EDR) sensor installed on the computer has no view into that VM. To close the gap, IT and security admins can run the sensor inside the VM, so that activity there appears in the console their security team already uses. The integration is in beta for Team and Enterprise plans.

**When the VM runs.** The VM starts the first time something needs it, which is usually when a user opens Cowork. It keeps running until Claude quits or the user signs out.

**What happens at each start.** Claude Desktop copies the vendor's sensor package into the VM and checks the package's signature against the approved key of the vendor that the admin named. With a valid signature, Claude runs the vendor's install script inside the VM, and it does so no more than once per VM start. If the admin has not set the setting, nothing is installed.

**What happens afterward.** The sensor connects to the vendor's cloud and reports activity in the same way that it does from the rest of the computer. It is able to send telemetry and data out of the VM, outside the Cowork network allowlist.